**What the `usage` token counts represent**

The `usage` object in the Claude Messages API reports billing and rate-limit usage. Anthropic's API bills and rate-limits by token counts, because tokens represent the underlying cost to its systems. These counts do not match one-to-one with the visible content of a request or response. The API transforms each request into a format suitable for the model, and the model's output passes through a parsing stage before it becomes the response. As one consequence, `output_tokens` is non-zero even when Claude's response is an empty string.